The code execution tool result in a Claude API response lists an ID for each file that Claude saved to its output directory, and the application downloads those files with the Files API. Files written elsewhere stay in the container and aren't returned. This Anthropic Python SDK function collects the `file_id` values from `item.content.content` after checking two block types:

```python
def extract_file_ids(response: Message) -> list[str]:
    file_ids: list[str] = []
    for item in response.content:
        if item.type == "bash_code_execution_tool_result":
            content_item = item.content
            if content_item.type == "bash_code_execution_result":
                for output_block in content_item.content:
                    file_ids.append(output_block.file_id)
    return file_ids
```